**Q: Since I changed our wrapper to build a clean environment for Claude Code, files users attach to sessions no longer download. No errors. What broke?**

Check whether you dropped `CLAUDE_SESSION_INGRESS_TOKEN_FILE`. In Claude Code self-hosted environments (public beta on Team and Enterprise plans), that variable is the absolute path to a per-session file holding the current session JWT, which stays fresh across token refreshes. Shell subprocesses read the file to build their `Authorization` header when they download attachments the user added to the session.

A wrapper that ends in `exec` preserves the variable automatically. One that rebuilds the child's environment must carry it over explicitly; otherwise attachment downloads silently stop working.